**Q: New to these plugins. Who is employment-legal actually meant for, and what if my work is something else?**

The preamble that opens the `cold-start-interview` skill answers both parts. It says the `employment-legal` plugin, from the GitHub repository anthropics/claude-for-legal, is for people who handle hiring, terminations, investigations, leave, policies, worker classification and international expansion. For anyone whose work falls outside those seven areas, the preamble asks "Not your area?" and points to a different command:

```
/legal-builder-hub:related-skills-surfacer
```

The skill keeps this preamble to 3-4 short lines and has Claude ask whether you want the quick or full setup before anything else.